Centering a block of text, leaving space above and below it, and pulling it in from both sides are layout choices made on the block that contains the text runs. With the `docx` JavaScript library they are written as `alignment: AlignmentType.CENTER`, `spacing: { before: 200, after: 200 }` and `indent: { left: 720, right: 720 }`, while the text runs go in `children`.

```javascript
new Paragraph({ alignment: AlignmentType.CENTER, children: [new TextRun("Line 1")] })
```

The class that accepts these options is `Paragraph`, demonstrated in docx-js.md in the Resume Generator demo of Anthropic's claude-agent-sdk-demos repository.